**Issuer** differs from the endpoint fields of **Tunnel OAuth configuration**, the Claude Enterprise connector setting that stores OAuth values for an MCP server behind an MCP tunnel. Claude opens no connection to it and uses it for validation alone. An internal value such as `https://sso.example.corp:8443` is therefore acceptable even though only your network can reach that host. The value to enter is the `https://` issuer identifier that appears in the authorization server's metadata and in its tokens.